**Q: A colleague told me Bigdata.com in Claude can search our own internal files too, and that I won't need to look up tickers first. True?**

Your colleague is right on both points, going by Bigdata.com's Claude marketplace listing. Users can search their own private documents alongside the public corpus, and results from those private files are cited the same way as the public material. As for tickers, Bigdata.com has entity resolution, a feature that maps names and tickers automatically. The listing says this needs no lookups, so a user can refer to a company by name or by ticker without first finding the matching identifier by hand.